The Claude Academy course "Deploying Claude Enterprise with Confidence" gives every decision lesson an identical structure of three steps. The steps are "your decision," "the choices you can make," and "if you change this later." The decisions taught this way are the Claude Enterprise rollout decisions on Structure & Identity, Access, Governance, Spend, and Visibility.